**Q: I've built a basic RAG prototype already. Does the Claude Academy Vertex AI course go beyond embeddings?**

It does. The Retrieval Augmented Generation (RAG) module of "Claude with Google Cloud's Vertex AI" has nine lessons, and text embeddings is only the third:

- Introducing Retrieval Augmented Generation
- Text chunking strategies
- Text embeddings
- The full RAG flow
- Implementing the RAG flow
- BM25 lexical search
- A Multi-index RAG pipeline
- Reranking results
- Contextual retrieval

The last four lessons, on BM25 lexical search, a multi-index pipeline, reranking and contextual retrieval, come after the implementation lesson. The module finishes with the "Quiz on Retrieval Augmented Generation", listed at 6 minutes, which is quiz 5 of the course's 9.